**Must sample IDs be squeezed into the tool description?**

*Our order ids look like `A-1001`. So far I've written "for example A-1001" into the `Description` string of my tool, assuming the Claude API has no proper place for samples. Is there a cleaner way in Go?*

There is a dedicated field. `anthropic.ToolParam` in the Anthropic Go SDK has `InputExamples`, a `[]map[string]any` in which each map is one sample input for the tool. For a `lookup_order` tool whose schema requires a string `order_id`, the map uses that property name as its key:

```go
{OfTool: &anthropic.ToolParam{
    Name:          "lookup_order",
    Description:   anthropic.String("Look up an order by id. Returns it as JSON."),
    InputSchema:   anthropic.ToolInputSchemaParam{Properties: map[string]any{"order_id": map[string]any{"type": "string"}}, Required: []string{"order_id"}},
    InputExamples: []map[string]any{{"order_id": "A-1001"}},
}},
```

It is a plain field, so no beta namespace or beta header is needed.